Salesforce in Claude, a plugin in the Claude marketplace, lets a user handle Salesforce work without leaving the Claude conversation. The tasks its listing names are prepping for meetings, checking pipeline, planning campaigns, managing quotes and orders, and updating Salesforce. Builders have a further use for it, since they can also configure and customize Salesforce through the plugin.